A pinned `skver_...` version on a custom Agent Skill does two jobs in Claude Messages API requests. First, it freezes deployed behavior: later updates to the Skill do not change what the request runs. Second, it protects prompt caching. With `"latest"`, publishing a version whose Skill description differs can invalidate the cached prefix. This Python `container` value pins the version:

```python
container = {
    "skills": [
        {
            "type": "custom",
            "skill_id": "skill_01AbCdEfGhIjKlMnOpQrStUv",
            "version": "skver_01AbCdEfGhIjKlMnOpQrStUv",
        }
    ]
}
```